"Which list do I copy?" asks a developer at a craft brewery. His batch-planning app sends requests to the Claude API, and Claude looks up tank levels through the brewery's MCP server, which receives tool calls. He put the list labeled "inbound" into his incoming rules because the names matched.

Anthropic names its IP address lists from its own point of view, so decide by who opens the connection:

- **Anthropic connects to you:** use the outbound addresses. Tool calls to the MCP server leave Anthropic and arrive as incoming traffic on the brewery's network.
- **You connect to Anthropic:** use the inbound addresses. The app's requests to the Claude API, along with visits to Claude Console or claude.ai, are outgoing traffic for the brewery.

The outbound list therefore belongs in his incoming rules, and the inbound list belongs in his outgoing rules.